The `k12-lesson-plan-creation` skill in Anthropic's k12-teacher-skills repository tells Claude to extract six things from OpenSciEd lesson materials in the Learning Commons Knowledge Graph: the unit anchoring phenomenon, the unit driving question, the lesson's investigative phenomenon or question, the lesson's position in the unit storyline, which SEP(s) (science and engineering practices) and CCC(s) (crosscutting concepts) are foregrounded, and any specific routines or activity structures used. It forbids reproducing OpenSciEd student-facing text, investigation prompts or discussion questions verbatim; these must be rewritten as original content.